**Q: How do I make Claude Sonnet 5.6 return readable thinking, and how should my app lay it out?**

By default, its `thinking` blocks have no text. Set the `display` field in the thinking configuration of your Messages API request. The Ruby SDK spells it `display_`, and the C# and Go SDKs use `Display`. Choose between two values:

* `"updates"` gives only a summary of each progress update, the notes written between tool calls. It requires the `thinking-display-updates-2026-08-18` beta header.
* `"summarized"` gives summaries of the reasoning plus those progress updates.

For layout, walk through the content in arrival order, rendering `text` blocks and any `thinking` blocks that aren't empty. Asking for progress updates in your prompt is another option on Claude Sonnet 5.6.